A pricing lead at a manufacturer has to sign off on an updated price list. The margin on one product line has moved since last week, and she knows that two analysts and an AI agent have all been working in the workbook. She wants to know which cells changed and who or what changed them. Rockhopper MCP, from the Claude marketplace, addresses this kind of review before sign-off. It shows exactly what changed between versions of an enrolled file, down to the cell, and it indicates whether each edit was made by a person or an AI agent. One of its listed tools is `get_cell_history`. She can read the differences through her AI assistant before deciding whether to approve.